**We synced our Claude design system from GitHub a while back, and I've spent ages writing usage notes since. Engineering just changed some tokens. Will syncing again wipe my work?**

Your notes are kept. Running Sync from GitHub again updates the values that changed and adds the new ones, while your usage notes, overview text, fonts and assets stay in place. Removals get a check with you: when the code has stopped defining a token, Claude lists that token and asks before taking it out of the design system. Claude is also designed to leave the repository itself unchanged. Design systems are a beta feature on Pro, Max, Ultra, Team and Enterprise plans, and they aren't available on the Free plan.